The Shippo connector is a listing in the Claude marketplace that brings multi-carrier shipping to Claude. Its stated range runs from a single package to high volume. The connector acts against the user's own Shippo account, Shippo being shipping software that connects businesses to USPS, UPS, FedEx, DHL, and 40+ more carriers from one API. The listing includes an "Add to Claude" link.